Enterprise admins decide whether Claude can act in the browser, because on Enterprise plans the extension that allows it is off by default; an admin can enable it and restrict it to approved domains. For a user, setup means installing the extension from the Chrome Web Store, signing in, and opening its side panel. The extension is Anthropic's Claude in Chrome.